A console tool that shows one page of message batches and waits for a keypress before loading more needs control over page requests. The Anthropic C# SDK offers it through manual pagination. After `var page = await client.Messages.Batches.List();`, the tool displays `page.Items`, asks `page.HasNext()` whether the Claude API has another page, and runs `page = await page.Next();` only when the user wants it. `Items` is a property, while `HasNext` and `Next` are methods.